Signing a Business Associate Agreement (BAA) with Anthropic leaves a company on Claude Platform on AWS able to use Enterprise Frontier Safeguards (EFS), which is in beta. The setting that shuts an organization out of EFS is HIPAA readiness: while it is turned on, that organization can't get access. Anthropic's guidance is to run workloads with protected health information (PHI) in a separate organization with HIPAA readiness turned on, and never to send PHI to an EFS workspace.